**`/color` and agent view**

The `/color` command in a Claude Code session sets a color that carries over into agent view, the research-preview list of background sessions opened with `claude agents`. In that list, the session's name is tinted with the color you chose. The tint also applies to a session that began in your terminal and was then sent to the background, whether you did that by pressing `←` or by running `/background`.